# Reference cards: signals for a host interface in the Claude Agent SDK for TypeScript

A host is the app that drives Claude Code through the SDK. These cards cover additions from versions 0.3.332 to 0.3.336 that let a host observe a session or report on it.

**`config`**
- *Where:* a value of `PermissionDecisionClassification`.
- *Added in:* 0.3.336.
- *Use:* The host reports it for a permission answer that it gave without asking anyone.

**`description`**
- *Where:* `tool_progress` heartbeat messages.
- *Added in:* 0.3.333.
- *Use:* A host that connects partway through a call can name what is running.
- *Scope:* The addition covered four tools, which are Bash, PowerShell, Agent and Monitor.

**`utilization_precise`**
- *Where:* the rate-limit windows and the `model_scoped` rows in the `get_usage` response.
- *Added in:* 0.3.335.
- *Use:* It carries the same percentage with one decimal place.
- *Caution:* The field appears only when the server sends it, so a usage meter has to cope with a response that lacks it.

**`Interrupt`**
- *Where:* a hook event, one of the named points at which hooks run.
- *Added in:* 0.3.335.
- *Types:* The `InterruptHookInput` type arrived with it.

**`PreSkillShellCommand`**
- *Where:* a hook event.
- *Added in:* 0.3.332.
- *Types:* Both an input type and an output type came with the event.

A host that relies on all five needs SDK version 0.3.336 or newer, because `config` was the latest to arrive.